**Q: Are self-hosted sandboxes limited to the newest Claude models? Some of our Managed Agents agents are still on 4.x.**

There is no such limit. Self-hosted sandboxes (beta) work with every Claude model available in Claude Managed Agents. A `self_hosted` environment has no model setting, since you pick the model on the agent. Supported models include:

- **4.x:** `claude-opus-4-8`, `claude-opus-4-7`, `claude-opus-4-6`, `claude-opus-4-5-20251101`, `claude-sonnet-4-6`, `claude-haiku-4-5-20251001`
- **Opus:** `claude-opus-5-6`, `claude-opus-5-5`, `claude-opus-5`
- **Sonnet:** `claude-sonnet-5-6`, `claude-sonnet-5-5`, `claude-sonnet-5`
- **Haiku:** `claude-haiku-5-5`
- **Fable:** `claude-fable-5-2`, `claude-fable-5-1`, `claude-fable-5`
- **Mythos:** `claude-mythos-5-2`, `claude-mythos-5-1`, `claude-mythos-5`, `claude-mythos-preview`

An agent configured with `claude-sonnet-4-6`, for example, can run sessions on a self-hosted environment just as one configured with `claude-opus-5-6` can.